**An old tutorial says to enable Claude's reasoning with `type: enabled` plus a token budget. Is that still right for `claude-opus-5-6`?**

No. That syntax is manual extended thinking, and Claude 4.7 and later models don't support it. A Claude API request that sends `type: enabled` with a `budget_tokens` value to one of them, Claude Opus 5.6 included, gets a 400 error. The replacement is adaptive thinking, in which Claude determines when and how much to think.

```json
{
  "thinking": {"type": "adaptive"},
  "output_config": {"effort": "high"}
}
```

Drop `budget_tokens` and steer depth through `effort` in `output_config`, as in the request fields above. The tutorial's syntax still applies to earlier models: Claude Opus 4.6 and Claude Sonnet 4.6 accept either mode, and Claude Haiku 4.5 supports the manual mode only.